**Q: How do I see which part of my Claude tool-use loop eats the tokens?**

Print `usage.input_tokens` each time a Messages API response comes back. In Python:

```python
resp = client.messages.create(...)
print(resp.usage.input_tokens, "input tokens")
```

Then compare an early request with a late one. The first request carries only what every request sends: tool definitions, system prompt and question. Later requests add tool calls and their results, so the difference shows which part grew.

In a Claude Academy demo recorded in September 2026 on `claude-sonnet-5`, a classic loop asked for one tool call per response. Request 1 carried 606 input tokens. Request 37, which also held 36 earlier tool results, carried 47,905. Results may differ on newer models.